A language-learning app is trialing Claude Haiku 5.5 for sorting learner support tickets, and the developer faces a blank spreadsheet with no idea which columns to track. Two measurements form a starting set for evaluating ticket routing with Claude: accuracy and cost per classification.

Accuracy comes from comparing the intent Claude predicted with the actual intent recorded in each test case. Cost per classification comes from the input and output tokens that the Claude API reports for each call. With the Python SDK, both need a single line:

```python
correct = actual_intent.strip() == intent.strip()
usage = message.usage
```

Here `intent` is the label parsed from the reply and `message` is the API response. These two metrics are an example, not a complete list. A team might need to assess Claude along further axes, chosen according to the factors that matter for its own product.